**Comparison: five vertical plugins and the connectors they share**

Claude for Financial Services, Anthropic's anthropics/financial-services repository, groups skills and slash commands into vertical plugins. Five of them divide the work as follows.

| Plugin | What it adds |
|---|---|
| investment-banking | CIMs, teasers, process letters, buyer lists, merger models, deal tracking |
| equity-research | Earnings notes, initiations, model updates, thesis and catalyst tracking |
| private-equity | Sourcing, screening, diligence checklists, IC memos, portfolio monitoring |
| fund-admin | GL recon, break tracing, accruals, roll-forwards, variance commentary, NAV tie-out |
| operations | KYC document parsing, rules-grid evaluation |

Three of the plugins follow something over time, each with a different object. The investment-banking plugin tracks deals, equity-research tracks theses and catalysts, and private-equity monitors a portfolio. Their written products also differ: bankers get CIMs (Confidential Information Memorandums), teasers and process letters, research analysts get earnings notes and initiations, and private-equity teams get IC memos and diligence checklists. The fund-admin plugin centers on a fund's accounting, from tracing breaks to tying out NAV. The operations plugin has the shortest list, with two KYC tasks.

The data layer is common to all five. Connectors, the MCP (Model Context Protocol) servers that link Claude to data, are centralized in the core financial-analysis plugin. Among those listed are:

- FactSet, at `https://mcp.factset.com/mcp`
- Morningstar, at `https://mcp.morningstar.com/mcp`
- Daloopa, at `https://mcp.daloopa.com/server/mcp`
- Moody's, at `https://api.moodys.com/genai-ready-data/m1/mcp`
- S&P Global, at `https://kfinance.kensho.com/integrations/mcp`
- MT Newswires, at `https://vast-mcp.blueskyapi.com/mtnewswires`

Access to any of them may require a subscription or API key from the provider.